**Q: I'm new to product management and trying RICE through the roadmap-update skill. Counting users and work makes sense to me, but how do I put a number on how much something helps, or how sure I am?**

Those two dimensions are Impact and Confidence, and the roadmap-update skill in Anthropic's Product Management plugin gives a fixed scale for each. RICE is (Reach x Impact x Confidence) / Effort.

Impact is scored per person reached: 3 = massive, 2 = high, 1 = medium, 0.5 = low and 0.25 = minimal.

Confidence rates your reach and impact estimates: 100% = high (backed by data), 80% = medium (some evidence) and 50% = low (gut feel). An initiative with high impact and only some evidence behind it would therefore score 2 and 80%.